**Q: Say a job burns exactly one million input tokens and one million output tokens. What's the bill on Claude Fable 5.2, and on Claude Opus 5?**

At standard speed, Claude Fable 5.2 charges $8 USD for the million input tokens and $40 USD for the million output tokens, so $48 in total. Claude Opus 5 charges $5 and $25, or $30.

Fast mode (`speed: "fast"`) doubles each rate. Claude Fable 5.2 goes to $16 input and $80 output, making that job $96. Claude Opus 5 goes to $10 input and $50 output, making it $60. One exception applies: on Claude Models on Google Cloud (Google managed), Google Cloud sets the prices for Claude Fable 5.2 fast mode.